A developer at a design agency wants to know whether Anthropic's Slack-and-SaaS plugin collection documents enough of her team's task tracker to handle comments, file uploads and change notifications, or only basic to-do lists.

The answer is in Anthropic's GitHub repository anthropics/claude-tag-plugins, which holds plugins that connect @claude to common SaaS services. Its asana plugin contains the asana-api skill, and that skill includes an Asana REST API endpoint reference at `references/api.md`. The reference covers users and workspaces, projects and sections, tasks, task search, stories (comments and activity), subtasks and dependencies, tags, attachments, custom fields, teams and portfolios, webhooks, the Batch API and audit log events, followed by cross-cutting notes. Comments fall under stories, uploads under attachments, and notifications under webhooks, so each of her three topics has its own part of the file.